"No drop" is the default quality setting in the `/claude-api latency-optimize` workflow for Claude applications. Under it, every change that fits is tested. Only the changes that score at least as well as today's setup on the project's eval (its own quality test) are kept, with allowance for normal run-to-run noise. The setting depends on having an eval: when a project has none, the quality question is skipped and results carry the label "quality not checked".